Sessions started by Sentry webhooks use their own Sentry access, separate from the sign-in used while chatting with Claude Code during setup. For that reason a user of the Sentry autofix quickstart (anthropics/claude-quickstarts) signs in twice: once for Claude Code's plugin credential, and once through `npm run sentry-login`, whose OAuth grant is stored in the vault. Under the quickstart's CLAUDE.md, Claude must leave Claude Code's credential storage uninspected and uncopied, and a Sentry API token must stay out of `.env`, shell variables and the agent prompt.